**Q: I know the workspace ID and the user ID. How do I fetch, change or drop that one member of the workspace in the Anthropic Rust SDK?**

Three methods on `client.organization().workspaces().members()` target a single member, and all of them use the path `/v1/organizations/workspaces/{workspace_id}/members/{user_id}`. The HTTP verb is what differs:

- `retrieve(MemberRetrieveParams)` sends `GET`, and awaiting it returns `WorkspaceMember`.
- `update(MemberUpdateParams)` sends `POST`, and awaiting it also returns `WorkspaceMember`.
- `remove(MemberRemoveParams)` sends `DELETE`, and awaiting it returns `MemberRemoveResponse`.

Because `remove` returns its own response type, code that handles the result of `retrieve` or `update` as a `WorkspaceMember` can't treat the removal result the same way.